**Which Claude 5.5 model can run with no thinking at all?**

A developer who wants a Claude 5.5 model to skip its written reasoning entirely has one choice among Opus 5.5, Sonnet 5.5 and Haiku 5.5: Haiku 5.5. Neither Opus 5.5 nor Sonnet 5.5 takes the fully-off setting. The effort level has to stay at `high` or below for it to work. On the Claude API, the setting that does this is:

```
thinking: {"type": "disabled"}
```